Prompting guidance for the Claude API memory tool covers what gets saved as well as how it is arranged. The tool gives Claude files under `/memories` that last between sessions, and a sentence in your prompt can narrow the content written there. The pattern is:

```text
Only write down information relevant to <topic> in your memory system.
```

Replace `<topic>` with the subject the agent should track. For a coding agent, the filled-in version might be "Only write down information relevant to the build configuration in your memory system."